**I'm new to this. The bioRxiv Connector for Claude pulls from bioRxiv and medRxiv, so I assume everything hosted there has already been through peer review, like a journal?**

No, that assumption is mistaken. bioRxiv and medRxiv are preprint servers, and the research papers they host are posted before peer review. Their subject matter is the biological and medical sciences. So when Claude uses the bioRxiv Connector, which is listed as "bioRxiv" in the Claude marketplace on claude.com, the two servers it reaches are collections of biological and medical research papers that were put online ahead of peer review rather than after it.